To give Claude Code a specific constraint or convention, a developer can write it in a markdown file under `.claude/rules/`. If the file has no path scope, it loads at the start of each session and returns after compaction, just as CLAUDE.md does, so it may spend tokens on tasks where it doesn't apply. Anthropic calls these files rules, and the always-loaded kind unscoped rules.